**Q: Doesn't the Cloud SQL database for Claude apps gateway need a public IP so Cloud Run can connect to it?**

It doesn't. The Google Cloud example puts the Cloud SQL for PostgreSQL instance on a VPC through Private Services Access, a one-time setup per VPC, so the instance has no public IP. With the VPC and that setup in place, create the instance:

```bash
gcloud sql instances create claude-gateway-db \
  --database-version=POSTGRES_16 --edition=enterprise --tier=db-g1-small --region="$REGION" \
  --network="projects/${PROJECT_ID}/global/networks/${VPC}" --no-assign-ip
```

After you create the `claude_gateway` database and the `gateway` user, the gateway connects over the private address:

```
postgres://gateway:<password>@<private-ip>:5432/claude_gateway?sslmode=require
```

One network condition applies on both tracks: the Cloud Run or GKE runtime must be on that VPC or routed into it.